**Q: I read that Claude supports customer-managed keys, so any cloud's KMS works on Claude Platform on AWS, yes? Ours are in Google Cloud.**

Those keys won't work there. Customer-managed encryption keys (CMEK) on Claude Platform on AWS are limited to AWS KMS. Google Cloud KMS keys cannot be registered, and neither can Azure Key Vault keys.

An AWS KMS key also has to meet three placement conditions:

- It is a single-region key.
- It is in the same AWS account as the workspace it's attached to.
- It is in the same region as that workspace.

Its key policy must also grant access to the `aws-external-anthropic.amazonaws.com` service principal. A KMS key that satisfies all of this can then be registered and attached to the workspace.